Must a small knitting-pattern marketplace build a token-exchange setup before its agent can be pointed at a file? The developer saw a cURL example that reads an access token from `ANTHROPIC_AUTH_TOKEN` and concluded that her existing API key was useless for the job.

It isn't. An access token from Workload Identity Federation, obtained by exchanging a workload's identity token, is one credential among several. The Claude API accepts others, such as an API key, for requests like creating a Claude Managed Agents (beta) session with file references in `metadata`. With a Python SDK `client` authenticated by her key, she creates the session:

```python
session = client.beta.sessions.create(
    agent=agent.id,
    environment_id=environment.id,
    metadata={"input_file": "s3://my-bucket/data.csv"},
)
```

If her sessions run in self-hosted sandboxes, the API key stays out of them. Her launcher forwards the work item's secret, issued for that one session, never the API key or the environment key.